**Thinking settings that allow effort to vary mid-conversation**

To vary effort within a Claude API conversation, either leave `thinking` out of the request (`Thinking` in C# and Go) or set it to `{"type": "adaptive"}`. Certain settings block the change. Claude Sonnet 5.5 rejects it under `{"type": "between_tools"}`, while Claude Haiku 5.5 and Claude Opus 5 reject it under `{"type": "disabled"}`. Each case yields a 400 whose message says effort cannot change when thinking is disabled. The feature subject to this limit is per-message effort, a beta driven by a `system` message.